**A reviewer that Rosa keeps describing from scratch**

Rosa maintains a booking site for a dental chain. Several times a week she types the same long paragraph into Claude Code, asking for a helper that reads her files and lists weak spots. She would like to write those instructions once.

A custom subagent fits. A subagent is a specialized assistant in Claude Code that handles one type of task, and it is defined in a Markdown file with YAML frontmatter, the settings block at the top. Rosa has two ways to get that file. She can describe the subagent to Claude, say where to save it, and let Claude write it, or she can write the file by hand.

Two things shape the result. Where the file is stored decides who can use the subagent, and the frontmatter decides what the subagent is able to do.